**Q: Our team buys Claude through a cloud provider. Can we still use Claude Managed Agents, or is it limited to Anthropic's own API?**

You aren't limited to the Claude API. Claude Managed Agents is offered on four platforms, with beta status on every one of them:

- Claude API
- Amazon Bedrock
- Claude Platform on AWS
- Claude Models on Google Cloud (Anthropic managed)

Amazon Bedrock and Claude Platform on AWS are listed as separate platforms, and both are supported. On the Google side, the supported offering is the Anthropic-managed one, named Claude Models on Google Cloud (Anthropic managed). Whichever of the four you use, treat Managed Agents as a beta feature.